If a Go project has to be on Claude API version `2026-10-21`, the change happens in its dependency on the Anthropic Go SDK. The SDK's major version sets the API version, and the first release to use `2026-10-21` is 2.0.0. The project upgrades to major version 2 and imports the library from the module path that ends in `/v2`:

```go
import (
	"github.com/anthropics/anthropic-sdk-go/v2" // imported as anthropic
)
```